**Q: I'm poking around the Zoom plugin in anthropics/knowledge-work-plugins and want to build an iPhone app that joins meetings. Does it say where the official iOS docs live?**

It does. The Zoom plugin, a partner-built Claude plugin for planning, building and debugging Zoom integrations, includes a file called the iOS Reference Map under its Meeting SDK skill. That map names two sources for the Zoom Meeting SDK on iOS:

- Docs: https://developers.zoom.us/docs/meeting-sdk/ios/
- API reference: https://marketplacefront.zoom.us/sdk/meeting/ios/annotated.html

The two addresses are on different hosts: the docs are on developers.zoom.us, while the API reference is on marketplacefront.zoom.us. In the repository, the map's path is `partner-built/zoom-plugin/skills/meeting-sdk/ios/references/ios-reference-map.md`.